An analyst is comparing companies that switched the language model behind their AI agents. He wants a case with a before-and-after number, and he wants to rule out growth that came only from new signups.

Runway's change to Runway Agent, its agent for making video, images and audio, fits his need. In the four weeks after Claude Sonnet 5.5 became the agent's default reasoning layer (the model that plans and makes decisions at each step), weekly Agent tasks rose about 23% with the same cohort of users. Since the group of people was unchanged, the increase reflects each person handing over more work, which Anthropic's Runway case study attributes to users being satisfied with the output. Over that same period the agent also became cheaper to run. The analyst can cite the figure as roughly 23%, measured over four weeks.